"Unblocking Code Review with Claude Managed Agents" is a recipe that builds the same steps as the `pr_review_crew` recipe in anthropics/claude-cookbooks, titled "Unblocking code review with the Claude Agent SDK". Those steps are finding bugs in a pull request, proving each with a failing test, and patching the proven ones. The difference is the foundation: this version runs on Managed Agents instead of the Claude Agent SDK.